**Can the worker in my self-hosted sandbox expose more than the agent's standard tools? I'd like Claude to query a database that sits behind one of our private MCP servers.**

Yes. In Claude Managed Agents self-hosted sandboxes (beta), the worker, meaning the process on your infrastructure that runs tool calls, can serve custom tools of your own to a session. Those can include tools from an MCP server inside your network: you wrap the MCP server as custom tools, and the worker serves them next to anything else you've written.

Wrapping lets you skip an MCP tunnel, the separate feature that controls how Anthropic reaches MCP servers in your network. Tool inputs and outputs still flow to Managed Agents on Anthropic's side so the model can receive the results.